The verdict that Claude Approvals gives a pull request is the strictest of all the verdicts that apply, taken across every changed file. For what Claude does, the order is fixed: `blocks` outranks `comments`, and `comments` outranks `approves`. For people, each rule's `seats` requirement, which says who and how many have to approve, must be met. One person can count in several rules. Where the rules set different `max_age` values, results expire at the shortest of them.